**Before storing a JSON reply as the result**

A pipeline parses Claude's schema-shaped reply and moves to its next step, although the test run it asked about hasn't returned. This is possible because ending a turn doesn't end the work: a slow call can still be pending. Guard the step by looking up your own record of unfinished calls, or let the schema carry a field saying whether everything is complete. The situation arises on the Claude Messages API when structured outputs are combined with async tools.